A finance partner reviewing a support team's budget request asks a blunt question: has any real business saved time by giving its support operation an AI assistant, and how much? He wants a named company and a number before he reads further.

Anthropic's case study on Amazon Q in Connect offers one. Amazon Q in Connect is the customer service assistant of Amazon Connect, powered by Claude. According to the case study, businesses like Orbit have reported 10-15% time savings on every customer contact through AI-assisted support. The finance partner should record the figure as it is given: a range of 10-15%, stated per customer contact, and reported by the businesses that use the product, with Orbit as the named example.